**Q: How do the PR Review Toolkit agents get started, and is there a way to have everything checked before I open a pull request?**

The agents in the PR Review Toolkit plugin, listed in the Claude plugin marketplace, activate based on your requests. For a comprehensive quality check across all review dimensions, use a prompt like:

```
Review my code before I create this PR
```

The plugin's dimensions are comment accuracy, test coverage, error handling, type design, code guidelines and simplification opportunities. A narrower request triggers a narrower review. For example, "Check if the tests cover all edge cases" triggers the test analyzer, and "Review the error handling in this module" triggers silent failure detection.